A student named Diego is building a travel planner for a class project. He wants the smallest possible Swift program that asks Claude for an itinerary in the iOS 27 simulator and prints the answer.

With the beta package `ClaudeForFoundationModels`, which connects Claude to Apple's Foundation Models framework, the entry point is `ClaudeLanguageModel`. Diego creates one, passes it to `LanguageModelSession`, and uses the session as he would with any Foundation Models provider:

```swift
import FoundationModels
import ClaudeForFoundationModels

let model = ClaudeLanguageModel(
  name: .sonnet5,
  auth: .apiKey(ProcessInfo.processInfo.environment["ANTHROPIC_API_KEY"] ?? "")
)

let session = LanguageModelSession(model: model)
let response = try await session.respond(to: "Plan a 4-day trip to Buenos Aires.")
print(response.content)
```

The API key credential is for simulator development. A bundled key is extractable from a shipping app, so Diego shouldn't release with one. He also needs Xcode 27 (beta).